**Q: Our token endpoint will eventually trust issuers other than Anthropic. Does "one issuer URL equals one customer" stay safe?**

It doesn't hold everywhere. Claude Managed Agents does use a unique issuer URL for each customer, so in its workload authorization grants (signed JWTs identifying an agent and its organization; beta, by request) an exact `iss` match points to one organization. Some other issuers serve many customers and distinguish them by the `tenant` claim. For that reason, consider requiring `tenant` to match the customer as well. In a Managed Agents grant, `tenant` is the ID at the end of `iss`:

```json
{
  "iss": "https://identity.anthropic.com/issuers/iss_abcdefghijklmnopqrstuv",
  "tenant": "iss_abcdefghijklmnopqrstuv"
}
```